Keeping a cached Claude API prompt for one hour requires stating that lifetime in the cache control value. Rust code using the beta `anthropic` crate builds the value with `CacheControlEphemeral::new()` and chains the `ttl` setter, choosing the variant `CacheControlEphemeralTtl::OneHour`. The example puts that 1-hour setting on a system prompt block.

```rust
let system = TextBlockParam::new(long_system_prompt)
    .cache_control(CacheControlEphemeral::new().ttl(CacheControlEphemeralTtl::OneHour));
let message = client.messages().create(params.system([system])).await?;
```